**I'd like to tweak my Claude agent's system prompt on Amazon Bedrock from a shell script. What does a working curl command look like, including auth?**

Sign the call to the Claude Managed Agents Update Agent endpoint (beta) with AWS SigV4, and include the version and beta headers:

```bash
curl https://bedrock.$AWS_REGION.amazonaws.com/anthropic/v1/agents/$AGENT_ID \
    -H 'Content-Type: application/json' \
    -H 'anthropic-version: 2026-10-21' \
    -H 'anthropic-beta: managed-agents-2026-04-01' \
    --aws-sigv4 "aws:amz:$AWS_REGION:bedrock" \
    --user "$AWS_ACCESS_KEY_ID:$AWS_SECRET_ACCESS_KEY" \
    -H "x-amz-security-token: $AWS_SESSION_TOKEN" \
    -d '{"system": "You are a general-purpose agent.", "version": 1}'
```

The `--aws-sigv4` option does the signing, `--user` carries your AWS access key ID and secret key, and the session token travels in the `x-amz-security-token` header. In the body, `system` is the new prompt. The `version` value should be the agent's current version: the request fails if the server holds a different one.